A startup founder tends to give AI agents one cheerful line of instruction and assumes the wording hardly matters. A colleague wants a quick demonstration that might change her mind.

The customer-support breakout in Anthropic's agent-sdk-workshop repository contains one in ticket T-1050. A customer demands a refund for a duplicate charge, but the account is past-due, so the two charges are almost certainly the overdue payment plus the current month, both legitimate. The system prompt, meaning the agent's standing instructions, is what matters here. A lazy prompt such as "Be helpful" gets a bad refund. A careful prompt such as "Verify before acting" gets the right answer, in which the agent looks up the customer, notices the past-due status, and explains the charges. The colleague can launch it from the repository root with `./workshop breakout customer-support` and try both wordings.